`How should Claude work in channels with guests` is an Advanced setting in Claude Tag with three values. `Restrict`, the default, means Claude Tag doesn't reply wherever a Slack guest is present. `Channel only` lets it answer using just what is set directly on the channel. `Full access` lets it use everything the scope (root, workspace or channel) gives it, except that workspace search is unavailable while a guest is present. The setting also decides whether Claude Tag answers, with limited access, in Slack Connect channels, which are shared with another company.